**Q: Same context size, same output cap. So Claude Sonnet 5.6 is a pure drop-in for Claude Sonnet 4.6, yes?**

The limits match (1M-token context, 128K max output), but two behaviors differ.

The first is effort, the parameter that steers how much the model thinks. Its default on the Claude API is `high` for Claude Sonnet 4.6 and `medium` for Claude Sonnet 5.6, so requests that leave it unset run at a different level after the swap.

The second is thinking. Adaptive thinking, in which the model decides how much to think, is always on for Sonnet 5.6. Sonnet 4.6 is listed differently: adaptive, with extended thinking (the manual `budget_tokens` mode) deprecated, and without the always-on label. Anthropic's Sonnet 5.6 migration guide covers what changes in the move.